**Managed settings delivery in Claude Code**

Managed settings are the centrally defined Claude Code settings that admins control, and they can reach a session in three ways. They may arrive as server-managed settings from the Claude admin console, as an MDM or OS-level policy, or as a managed settings file. Anthropic's enterprise guide to securing coding agents (November 23, 2026) notes that the three differ in reach: Anthropic-hosted cloud sessions receive only the server-managed kind.